**I've been treating `getFullTranscriptionHistory()` in the Zoom Video SDK for Web as a plain synchronous getter. That's always safe, isn't it?**

No, it is not always safe. The live transcription guide in the Zoom plugin for Claude, found in Anthropic's knowledge-work-plugins repository, warns about this under the key point "Handle large histories": `getFullTranscriptionHistory()` may return a Promise. A Promise is a JavaScript object that stands for a result delivered later, so code that expects the history directly could receive a Promise instead.

The guide's wording is "may return", not "always returns", and the warning is tied to handling large transcription histories. Code that calls `getFullTranscriptionHistory()` should therefore be prepared for a Promise rather than assume an immediate value.